**Review comments on a hill-climbing write-up**

A developer tuned a Claude-powered ticket-routing app by hill-climbing on an eval, which means repeatedly running a fixed set of scored cases, changing the app, and running them again. The developer's summary read:

> "The average was low in the billing category, so I reworded the prompt and adjusted several other things over a few rounds. I lost track of the order. The cases I was looking at now nearly all pass, so I'm reporting that as the improvement."

**Comment 1: the diagnosis came from an average.** A low category score shows where failures cluster, and the developer guessed at the cause from that. Effective hill-climbing depends on reading the actual transcripts, the records of what the app did on each case, in place of pattern-matching on summary statistics.

**Comment 2: nothing links a change to its effect.** With several edits and no record of their order, nobody can say which one helped. The loop requires knowing which change produced which effect, and it requires a clean record of what was tried.

**Comment 3: the tuned cases are also the scored cases.** This is the central way to fool yourself in hill-climbing. The edits were shaped around the very cases now offered as evidence that the edits work.

**Comment 4: the reported figure is the wrong one.** Gains on the cases read during iteration are part of the process. The result is the test-set delta versus the starting point, meaning the difference between the test-set score at the end and the test-set score before any changes. The write-up should report that delta.